**A system message placed after the next tool result**

A mid-conversation system message (a `role: "system"` entry in the Claude Messages API `messages` array) can carry words that a user typed while tools from the previous request were still running. Placed after the next tool result, it lets a supported model such as Claude Opus 5.6 fold the input into its ongoing work rather than switch to it as a new request. Claude Sonnet 5.5 and Claude Haiku 5.5 are handled differently: append the words as a `text` block after the last `tool_result`, inside that same `user` message.